The prefixes `slab/` and `safeguards-data/slab/` receive new objects in the Sealed Safety Data bucket of an Enterprise Frontier Safeguards workspace (beta, Claude Platform on AWS) once the bucket selection has taken effect. Sealed Safety Data is prompts, responses and model reasoning encrypted in Anthropic's format. Trigger the objects with test requests free of sensitive data, then hold real traffic for 10 minutes after the first one lands. The signal is unreliable when another workspace already writes to the same bucket; in that case, ask your Anthropic account team before sending real traffic.